When an attach request fails an `encryption` check because a Google Cloud Storage bucket's default key was changed, the original key needs to go back in place before the Admin API request is resent. The interim key must not be disabled afterward, since anything written under it remains encrypted with it. For customer-owned storage in Claude Platform's Enterprise Frontier Safeguards beta, the repair is to apply the setup again, using the same folder and identical values, and to confirm that the plan contains no destroys.